**An upper bound for the image side of a PDF**

Multiply the page count by 1,568 to get the most visual tokens that a PDF's page images can use in a Claude API request. Twenty pages give a ceiling of 31,360, with text tokens added on top. Switching Claude models leaves the per-page maximum unchanged, because the API fits every page image within the limits of the Standard resolution tier.